A developer building a report generator for a small accounting firm wants her agent to install charting libraries in its container and reach its MCP servers, while all other outbound traffic stays shut. In Claude Managed Agents (beta), this is the job of an environment, a reusable configuration template for the containers that sessions run in. A `cloud` environment runs on Anthropic's infrastructure, and `limited` networking denies traffic by default until she opts in.

With the TypeScript SDK:

```ts
const env = await client.beta.environments.create({
  name: "my_env",
  config: {
    type: "cloud",
    networking: { type: "limited", allow_package_managers: true, allow_mcp_servers: true },
  },
});
```

The `networking` block sits inside `config`, next to `type`, and `name` stays at the top level. `allow_package_managers` permits PyPI, npm and similar registries, and `allow_mcp_servers` permits the MCP server endpoints configured on the agent. Both default to `false`.